Priya builds a freight-tracking backend on AWS. Her agent session on Amazon Bedrock is already created, and she has several inputs queued for it that must arrive in sequence. Her draft code makes one HTTP call per input.

The beta Send Events endpoint for Managed Agents sessions on Amazon Bedrock accepts a batch in a single call: `POST /anthropic/v1/sessions/{session_id}/events`. The session's ID goes in the `session_id` path parameter. The `anthropic-version` and `anthropic-beta` headers are optional. The body holds an `events` array, which is applied in order and is limited to 1000 events.

```bash
curl https://bedrock.$AWS_REGION.amazonaws.com/anthropic/v1/sessions/$SESSION_ID/events \
    -H 'Content-Type: application/json' \
    -H 'anthropic-version: 2026-10-21' \
    -H 'anthropic-beta: managed-agents-2026-04-01' \
    --aws-sigv4 "aws:amz:$AWS_REGION:bedrock" \
    --user "$AWS_ACCESS_KEY_ID:$AWS_SECRET_ACCESS_KEY" \
    -H "x-amz-security-token: $AWS_SESSION_TOKEN" \
    -d "$BODY"
```

Here `$BODY` is her JSON object containing `events`. Some event types restrict what else can share the request.